Claude Tag can stop joining new Slack channels for a name pattern while that pattern's bundles go on attaching in the matching channels where Claude is already present. This happens when the pattern has left the auto-join list but its bundles remain on the row, and it lasts until they are taken off. The **Auto-join channels** table flags such a row as **Not auto-joined**.